HTTP connections opened by the Anthropic Python SDK are released, by default, at the moment Python garbage collects the client object. To decide the timing yourself, there are two options. One is wrapping the work in `with Anthropic() as client:`, so that leaving the block shuts the HTTP client. The other is an explicit call to the client's `.close()` method.

```python
client = Anthropic()
message = client.messages.create(...)
client.close()
```